Building a multi-tenant B2B (business-to-business) app with organizations and role-based access is one job that a Claude marketplace plugin says it supports. Setting up waitlists and early access flows is another, and implementing billing is a third. All three claims come from the listing for the Clerk plugin, whose tagline, "Add authentication, organizations, and billing", names two of these areas directly.